**When the request leaves out a value that a tool field needs**

A user's request may simply not contain something a tool asks for, such as a license number. Schema enforcement can't produce the missing value, so the schema should allow null for that field. That happened in a September 2026 Claude Academy demo on Claude Haiku 4.5: the license number was nullable, 28 of the 100 requests said nothing about a license, and every one of those came back null, though results may differ on newer models. The feature in use was strict tool use in the Messages API, which governs format only.

```json
"anyOf": [
  {"pattern": "^PE-\\d{5}$", "type": "string"},
  {"type": "null"}
]
```